**The list shows two workspaces, yet the job gets into all of them**

Reading Terraform output for a ferry-booking site, a developer sees two workspace IDs on the sign-in rule for the timetable job and assumes that access ends there. The job still works in every Claude Platform workspace.

In the Anthropic Terraform provider, an `anthropic_federation_rule` whose `applies_to_all_workspaces` is `true` is enabled everywhere, whatever `workspace_ids` holds. Creating or destroying an `anthropic_federation_rule_workspace`, which otherwise enables the rule in one more workspace, only edits that list. So does enabling or disabling the rule outside Terraform.

To restrict the rule, set both of these arguments on it in the same apply:

```hcl
applies_to_all_workspaces = false
workspace_id              = "wrkspc_00000000000000000000000"
```

The rule is then enabled only in the workspaces on `workspace_ids`. That list can hold more than the one workspace you set, so check it.